An internal-tools developer, Hassan, has a script that Claude Code runs while an MCP tool is executing. It prints well-formed JSON, yet the event-specific part has no effect. The last line of the script returns status 1, which caused no trouble in his script that runs before tool calls.

The difference is the event. His script is a hook on `Elicitation`, which, like `ElicitationResult`, is nested inside MCP tool execution in the hook lifecycle. On these two events, Claude Code applies the `hookSpecificOutput` in the hook's JSON only when the hook exits 0. With any other exit code, including 2, it ignores `hookSpecificOutput`.

An event such as `PreToolUse` is more forgiving: schema-valid JSON can still decide the outcome after an exit 1. For `Elicitation` and `ElicitationResult`, Hassan makes sure every path that prints `hookSpecificOutput` finishes with `exit 0`.